**I benchmarked one task before and after letting the lead run alongside subagents, and the time barely moved. Is the advice wrong?**

*Coding agent, Claude Fable 5.1. I was expecting every run to get faster.*

A single run can't settle it, because the improvement is in average time to completion on coding tasks, not in each run. Claude Fable 5.1 frequently still waits for its subagents even when your harness allows the lead agent to continue. The savings come from those runs in which the lead moves on to other work while the subagents are busy, and those runs pull the average down. Check whether the lead waited in your test, and compare averages over many runs.